A contractor named Tobias has finished an engagement and is clearing his client's repository credentials off his machine. He expects the cleanup to end quietly, but Claude Code prints a line that begins `Couldn't finish removing your saved GitLab`. He is unsure whether anything is left to do.

There is. When Claude Code shows that message, the removal of the saved GitLab credentials did not complete, and the fix is manual: Tobias revokes each token himself at the service that issued it. A token is the credential that grants access, and the place to cancel it is its issuer. If more than one token is involved, he works through all of them, taking each to the service it came from. The same advice holds in the Claude Code CLI, the Desktop app and cloud sessions, because all three wrap the same CLI.